A Claude Managed Agents (beta) session can hold threads that belong to workflow runs, which are executions of agent-written programs, alongside threads that don't. To sort them, check one value on each thread or on its `session.thread_created` event. Threads that share a `wrun_` ID belong to the same run, and a `null` marks a thread that no run created. The value lives in `workflow_run_id`, spelled `workflowRunId` in the Java SDK, `workflowRunID` in the PHP SDK, and `WorkflowRunID` in the C# and Go SDKs.